`client.beta.organization.connectorRequests.requesters.list` is a beta method in the Anthropic TypeScript SDK that lists the requesters of a connector request. Its first argument is `directoryConnectorID`, the directory connector ID that identifies the request, and an object of request parameters follows. The method sends GET /v1/organizations/connector_requests/{directory_connector_id}/requesters and returns a `BetaConnectorRequestRequestersPageCursor`. Below, `client` is an SDK client and `params` holds the request parameters.

```ts
const requesters = await client.beta.organization.connectorRequests.requesters.list(
  directoryConnectorID,
  { ...params },
);
// BetaConnectorRequestRequestersPageCursor
```